A budgeting app stores chat history in a column with a length limit, and it wraps long lines for its admin viewer. Claude's reasoning text gets cut and re-wrapped along with everything else. On the next turn, the Claude API returns a 400 saying the block "cannot be modified".

This error is `thinking_modified`. It is separate from the preserved thinking prefix check, which looks at the conversation before a block. Here the replayed `thinking` block's own text differs from what the API returned, whether it was truncated, summarized or re-wrapped.

Thinking blocks must be stored and replayed byte for byte. The developer should find whichever storage step trims or reformats thinking text and remove it from the replay path, so the text sent back is identical to the text received.